**Q: I've already set up thinking and my tools on the first call to Claude Sonnet 5.5. When I send the tool output back, what should that second request look like?**

Make it match the first request, with the longer history as `messages`. The Claude Cookbook example of extended thinking with tool use repeats the same thinking configuration and the same `tools` list on the follow-up. In Python:

```python
MODEL_NAME = "claude-sonnet-5-5"
MAX_TOKENS = 16000
EFFORT = "xhigh"

response = client.messages.create(
    model=MODEL_NAME,
    max_tokens=MAX_TOKENS,
    thinking={"type": "adaptive", "display": "summarized"},
    output_config={"effort": EFFORT},
    tools=tools,
    messages=full_conversation,
)
```

`full_conversation` holds the user message, the unchanged assistant turn and the tool results. The `effort` value controls how hard Claude Sonnet 5.5 thinks. Setting `display` to `"summarized"` returns a readable summary of the reasoning, whereas the default on this model, `"omitted"`, returns thinking blocks with empty text. Thinking tokens count toward `max_tokens`, so leave headroom.